**Q: My request ends with an assistant message I wrote myself so Claude continues from it. Will that work on Claude Mythos Preview?**

It won't. That technique is called a prefilled response, or prefill: you supply the opening of the last assistant turn and the model carries on from there. Support for prefill on the last assistant turn ended starting with Claude 4.6 models and Claude Mythos Preview. An application that relied on it with earlier Claude models has to move to an alternative as part of migrating. Check every code path that builds Claude API requests and find the ones where the final message is a partial assistant reply, since each of those needs reworking before you change models.